After a rebrand, a coffee roaster's old domain forwards every visitor to the new one. The URL that its developer handed the administrator for the Claude approval service still uses the old name.

Inference hooks (Claude Enterprise organizations only) require the configured URL to be the final destination: the AI security server, the service that returns allow or deny verdicts, must respond without redirects. The URL must also use `https://` on port 443, and the server must present a certificate that validates against the public CA trust store.

The path is the flexible part. Anthropic posts to the whole configured URL and adds no fixed suffix, so any path that suits the server is fine. The fix is to configure the new domain directly, for example `https://hooks.example.com/roastery/verdicts`, with a publicly trusted certificate for that name.